Anthropic's guide "Using LLMs to secure source code" (May 27, 2026) treats the sandbox as a step that can be deferred. If a representative sandbox is impractical because of cloud dependencies, data stores, or other real-world complexities, teams can start with discovery instead. The guide, written around Claude Opus, says frontier models are good at finding vulnerabilities from source code alone, and that several teams, including Anthropic's own, found this effective. Without a running target, findings cannot be proven with a proof of concept, so teams should budget more time for verification.